**Attaching to a Managed Agents session: fetch history first and then stream, or the reverse?**

Stream first. An event that lands after you list history but before the stream opens would fall between the two. Opening the stream ahead of the listing closes that gap, and the order applies to the first connection and to each reconnect. In TypeScript, with `sessions` as the client's `beta.sessions` for Claude Managed Agents (beta), the top of the reference connection loop reads:

```typescript
stream = await sessions.events.stream(session.id);
if ((await sessions.retrieve(session.id)).status === "terminated") break;
for await (const event of sessions.events.list(session.id)) track(event);
```

`track` is the function that records each event and skips IDs it has already seen. The middle line stops the loop when the session's status is `terminated`.